**Q: When a Claude for Manufacturing skill publishes a report page, it should attach the same thing as an HTML file too, shouldn't it? A backup copy seems handy.**

It should not. The Claude for Manufacturing artifact style tells the plugin's skills, "Do not deliver the page twice." They publish the artifact, meaning the HTML page, and never also hand over the same content as a downloadable `.html` file. A file may ship beside an artifact only when it is a genuinely different deliverable that the skill already promises. The style guide gives two examples of such deliverables: the XLSX dataset and the pulse's short Operations page.